A bike-share operator's support agent needs two secrets: a login for an MCP server that holds ride records, and a key for a plain geocoding API. The developer's draft pastes both into the system prompt.

Claude Managed Agents (beta) stores credentials in Vaults, covering MCP auth as well as API keys for CLIs and SDKs. A vault credential has one of three types: `mcp_oauth`, `static_bearer` or `environment_variable`. The geocoding API is not an MCP server, so `environment_variable` is the type for it. That credential serves non-MCP APIs and CLIs that need a secret, and it is substituted at egress.

There are setups where `environment_variable` does not fit, self-hosted sandboxes being one example. If the operator later moves tool execution into its own infrastructure, the alternative is a custom tool that makes the geocoding call while the secret stays host-side.